To move an outreach email from what was noticed about a prospect to a next step, the writer spends one or two concrete sentences linking that signal to something the sender can help with, then makes one request that is specific and low in friction. The compose-outreach skill of the Common Room plugin, a partner-built plugin in Anthropic's knowledge-work-plugins repository, labels these two parts of its email format the "Value Bridge" and the "Ask", and places both after the opening.